To see where a Claude Security finding lives, with linked file paths and line ranges that may span several files and repositories, read its Location. Whether it is Open or Resolved, and when it was found, appears under Status. The person it is assigned to, if anyone, is the Assignee. Every change, newest first, is kept in History. The finding type, plus a CWE (Common Weakness Enumeration) ID where one applies, is the Category. A short name serves as the Title, and the Critical, High, Medium, or Low rating is the Severity. Claude Security is in beta for Enterprise plans.